**One request, a hosted tool and a homemade one**

*Is there a separate parameter for server tools, or a second call I need so Claude can both read a URL and run shell commands on my machine?*

One `tools` array covers both in the Claude API. The server tool, which Anthropic runs, is declared by its versioned `type`. Your client tool is declared with `name`, `description` and `input_schema`. In Python:

```python
tools = [
    {"type": "web_fetch_20250910", "name": "web_fetch", "max_uses": 5},
    {
        "name": "run_command",
        "description": "Run a shell command on this computer and return its output.",
        "input_schema": {
            "type": "object",
            "properties": {
                "command": {"type": "string", "description": "The command to run"}
            },
            "required": ["command"],
        },
    },
]

response = client.messages.create(
    model="claude-opus-5-6", max_tokens=4096, tools=tools, messages=messages
)
```

Both tools can then appear in one group of parallel calls, in which case the fetch waits for your `run_command` result.